The owner of a small castings business signs off on every price that leaves the building. He worries that if software starts writing documents, a wrong figure could go to a buyer or a vendor before anyone on his staff has looked at it.

Claude for Manufacturing, Anthropic's Claude plugin for drafting quotes, quality reports, and supplier requests, is designed with that checkpoint in place. Anthropic says the plugin's skills, of which there are 17, are built to end with a person's review before work reaches a customer or supplier.

In practice, Claude prepares the draft from the systems the business already runs, and the skill's last step is a human looking it over. The owner, or someone he assigns, reviews a quote before the customer sees it and a request before the supplier receives it.